When a call that sets or clears workspace rate-limit overrides on the Claude API fails with HTTP status 403, the field to inspect in the response body is `error.details.error_code`. For Set Workspace Rate Limits (`POST /v1/organizations/workspaces/{workspace_id}/rate_limits/{rate_limit_id}`), the code that goes with that status there is `sandbox_egress_restricted`. Error handling should also cover the general HTTP errors, since any method can return those as well.